Readers of a weekly technical digest want to know whether a development matters for builders now or remains lab-only. One Claude Managed Agents quickstart asks its agent to answer that in a "so what" line for each thematic cluster, alongside a single paragraph of synthesis and the 2-3 strongest sources. Grouping follows theme instead of source, and the authors who drove the most discussion in the scanned period are listed apart. These are the instructions of the Field monitor template.